**Is `content_block_stop` a safe trigger for running a strict tool call?**

*My agent loop on the Claude Messages API executes a tool whenever its block closes. I'm moving to strict tool calls. Anything to change?*

Yes: base execution on the stop reason. Run tool calls only when it is `tool_use`; in a stream, the stop reason comes in a `message_delta` event.

Strict tool calls can stream differently in two ways. The input might show up all at once at the end of the call, so don't depend on gradual fragments. The `tool_use` block can also remain open, meaning its `content_block_stop` event is never sent, and code that waits for that event won't see it. An open block is always the last one, since no further block follows it.